After six weeks of applying for accounting jobs, Priyesh has lost count. A recruiter calls about a role he barely remembers, and he realizes he needs one record of everything he has sent out.

The application-tracker skill in the Recruiter BFF plugin, listed free in the Claude marketplace, keeps that record. According to the listing, it stores the user's job applications in a plain CSV in the user's own folder and reports on the pipeline, meaning the set of applications in progress. The skill is used when the user says things like "I applied to X," "add this to my tracker," or "what's in my pipeline." Priyesh could log each new application with the first phrase and ask for a report with the last.